# Decision Guide: Is a Claude Code Agent Team Worth the Tokens?

An agent team runs several Claude Code instances together, with a lead session coordinating teammates. It is an experimental feature, enabled with `CLAUDE_CODE_EXPERIMENTAL_AGENT_TEAMS=1` in settings.json or the environment.

## What a team costs

Every teammate maintains a context window of its own, so a team consumes significantly more tokens than a single session, and usage grows with the number of active teammates.

## Matching the work to the tool

| Work | Choice | Reason |
| :- | :- | :- |
| Routine task | Single session | It is more cost-effective. |
| Research or a new feature | Team | The extra tokens are usually worthwhile. |
| Pull request review | Team | A lone reviewer tends to drift toward one kind of issue at a time. Separate security, performance, and test coverage reviewers cover all three at once, and the lead merges their findings when they finish. |
| Bug with an unclear root cause | Team | A single agent tends to settle on one plausible explanation and stop. Teammates who try to disprove each other's theories leave a survivor that is much more likely to be the real cause. |

## The cache decision

Teammates run in one of two display modes, in-process or split-pane. Requests from an in-process teammate sit outside the cache TTL (time to live) bucket of the main conversation. Its prompt cache therefore lasts five minutes by default, and a Claude subscription does not change that.

Setting `subagentPromptCacheTtl` to `1h` extends the cache to an hour. Weigh that against the price, because the API charges a higher rate for 1-hour cache writes.